**I always thought speeding up the average request drags the worst cases down with it. So for the handful of Claude API tasks that crawl, can't I just apply the usual optimizations?**

That assumption isn't safe. The typical wait and the slow tail, meaning the small share of tasks that take far longer than the rest, respond to different levers. A change chosen for the ordinary task may therefore miss your complaint.

Begin by finding out why those particular tasks are slow, and pick a lever only afterward. Your timing logs, rolled up per task, let you pick out the slow ones at no API cost, and the request-building code and agent loop show what those tasks do. Then choose a change that targets the cause you found.